Sofia coordinates a game studio's help pages, which live in one folder of the code repository. An AI agent updates them often, and waiting for two reviewers on every wording change is holding her up. She proposes skipping the gate for any branch whose name starts with a certain word.

Agent Approval Check, from anthropics/claude-code-action, has two auto-pass inputs, both empty by default. `exempt_path_prefixes` passes pull requests that touch only the listed path prefixes. `exempt_head_branches` passes pull requests whose head branch matches a glob pattern. Her proposal would use the second, but the README warns to leave `exempt_head_branches` empty: branch names are attacker-controlled, so they are not a safe place to encode trust. Listing the help folder in `exempt_path_prefixes` fits her goal, and a pull request that also touches files outside those prefixes does not get the exemption.